When a part of a brief would contradict the case theory, one of two things is wrong: the theory itself or the approach taken to that part. The prescribed response is to halt and raise the conflict instead of covering it up. Short of a conflict, the facts should be told so that the theory reads as their natural meaning, and the argument should tie law to facts in the theory's favor. These instructions to Claude form the theory check, Step 2 of the brief-section-drafter skill in Anthropic's claude-for-legal repository.